**My long system prompt won't cache in Java. I'm calling `.system(longSystemPrompt)`. Where does the cache setting go?**

It can't go there. In the Claude Java SDK, the plain `.system(String)` overload on `MessageCreateParams.Builder` has no way to carry cache control. For prompt caching, send the system message as a list of `TextBlockParam` objects through `.systemOfTextBlockParams(...)`, and attach a `CacheControlEphemeral` marker to the block you want cached:

```java
import com.anthropic.models.messages.TextBlockParam;
import com.anthropic.models.messages.CacheControlEphemeral;

.systemOfTextBlockParams(List.of(
    TextBlockParam.builder()
        .text(longSystemPrompt)
        .cacheControl(CacheControlEphemeral.builder().build())
        .build()))
```

The prompt text is the same as before. What changes is its form: a text block has a `.cacheControl(...)` builder call, and a bare string doesn't.